Batch processing, meaning the asynchronous handling of many Messages API requests through the Message Batches API, is offered on three platforms: the Claude API, Claude Platform on AWS, and Claude Models on Google Cloud (Anthropic managed). Its status is stable on each of the three, and each lists Messages API support as available for all models.